**Quieting a teammate's routine without touching shared files**

Arjun's team repository includes a saved procedure that he never uses. He has been editing its file locally to hide it from Claude Code, then remembering to keep that change out of his commits.

The `skillOverrides` setting removes the need for this workaround. It controls a skill's visibility from settings, leaving the frontmatter in `SKILL.md` alone, and it is meant for skills whose file you don't want to edit, such as those checked into a shared project repo. Arjun reverts his local edit and adds an entry keyed by the skill's name:

```json
{
  "skillOverrides": {
    "legacy-context": "off"
  }
}
```

Skills from plugins installed from a marketplace aren't affected by `skillOverrides`. If the unwanted skill came from such a plugin, Arjun would manage it through `/plugin`.